Documentary producers use a research assistant that writes long background briefs on twentieth-century wars and files them with a `save_brief` tool the developer wrote. One brief ends with `stop_reason` set to `refusal`. The developer's homemade fallback throws the work away and sends the original prompt to a second model.

With Resumable Messages enabled (beta, header `resumption-2026-10-08`), a refused turn can instead be taken over by another model as a fallback. The signal sits in `stop_details.resumption`, the object that says whether a turn can be resumed. Its type is `available` for an ordinary resume, while `available_on_other_model` is the type that can appear at a refusal.

Two cautions apply. The assistant must not run the refused response's tool calls, so `save_brief` stays idle. It also shouldn't treat `available_on_other_model` as if it were `available`; the handover follows the feature's refusal and fallback rules.